**Q: Do I need a Figma file to run the design-handoff skill?**

No. The `design-handoff` skill, from the design plugin in Anthropic's anthropics/knowledge-work-plugins repository, accepts either a Figma URL or a design description as its argument. Its usage line is:

```
/design-handoff $ARGUMENTS
```

The argument hint reads `<Figma URL or design description>`. When a Figma URL is provided, the skill tells Claude to pull the design from Figma. Without one, Claude is told to work from the description or screenshot you supply. A written account of the screen or a screenshot is therefore enough to start a developer handoff spec.